To see when Claude Code allowed or blocked an action, and whether a hook was the decider, look at permission decision events, which log the time, the allow or block outcome, and the hook's involvement. One case goes unrecorded on 2.1.309 and other builds released before mid-November 2026, namely a direct tool call refused by a managed hook. The events arrive through OpenTelemetry export, which requires both `CLAUDE_CODE_ENABLE_TELEMETRY` and `OTEL_LOGS_EXPORTER`.